**Decision guide: how should people get your MCP server in Claude?**

Once you have built a remote Model Context Protocol (MCP) server, which gives Claude access to your product or data, people add it to Claude as a connector. Three routes exist: a custom connector, the directory, and a plugin.

**Choose a custom connector when you can hand people an address.** A user, or an organization Owner, enters the server's URL and the connector is added. Anthropic does not review custom connectors.

**Choose the directory when people should discover the server inside Claude.** A directory listing requires Anthropic's approval first. After approval, people can find the connector in claude.ai on the web, in the Claude desktop and mobile apps, and in Cowork.

**Choose a plugin when the server should come with instructions.** A plugin packages the server along with skills, which teach Claude how to use it, and people install the two pieces together.

| Your goal | Route |
| - | - |
| Let a user or Owner connect by URL, without review | Custom connector |
| Be found in Claude after approval | Directory |
| Ship the server with its skills | Plugin |

The choice between the first two routes is not a choice of infrastructure, because directory connectors and custom connectors run on the same one. They differ in how people reach the server and in whether Anthropic reviews it, and a developer can offer both.